Nadia coordinates staff training at a hotel group. She wants her team's tool to learn when a session's recording can be shared, when a new hire is added to Zoom, and when someone's details are edited.

The WebSockets skill in the partner-built Zoom plugin for Claude, in Anthropic's knowledge-work-plugins repository, lists common Zoom events, and three of them fall outside the `meeting.` group. `recording.completed` means a cloud recording is ready. `user.created` means a new user was added. `user.updated` means a user's details changed. These three match Nadia's three questions in order. Her developer selects them under **Feature** → **Event Subscriptions** in the Server-to-Server OAuth app, with WebSockets as the method type. Each name then arrives in the `event` field of a JSON message over the persistent connection.